An administrator whose Claude Desktop configuration sets `disableDeploymentModeChooser` to `true` in order to hide Claude.ai sign-in can move to the replacement key by setting `deploymentMode` to `3p`. Versions earlier than 4.16336.0 do not read the new key. If the two are present together, a value of `3p` or `1p` overrides the old boolean. They also differ in who can alter them: a bootstrap server's response can change the old key, while `deploymentMode` is out of its reach.